Consider a research agent on the Claude API that has run dozens of searches. The output of every search went back to Claude as a tool result, and those results are still taking up the context window long after the agent used them. When stale tool output is the specific thing filling the window, context editing has a strategy that targets it: tool result clearing.